The Tripadvisor plugin for Claude, a server for querying Tripadvisor hotels data, offers three tools. Its Claude marketplace listing names them as follows:

- `compare_hotels`
- `hotel_details`
- `search_hotels`

These are the only tool names shown under the listing's "Tools" heading.